Type inference in the Claude PHP SDK turns native PHP 8 property types into JSON Schema types for structured outputs, the feature that has Claude respond according to a schema. The mappings are: `string` becomes `"string"`, `int` becomes `"integer"`, `float` becomes `"number"`, `bool` becomes `"boolean"`, and `array` becomes `"array"`. A property whose type is a class implementing the SDK's `StructuredOutputModel` interface becomes a nested object.